In a design review for a fitness-coaching app built on the Claude API, someone argues that changing effort mid-chat is harmless, citing a report that a first-party product kept its cache through such changes. The team is about to build its cost model on that claim.

The claim doesn't transfer. Reports from first-party product surfaces about keeping the prompt cache do not apply to API customers, because the serving path differs. The way to settle it is an API-side probe: run a conversation through the API, make the change, and compare `cache_read_input_tokens` with continuations that changed nothing. Caution is warranted, since one raw-API probe on a current top-tier Claude model re-billed the full prefix on 3 of 3 top-level effort switches and on none of 9 same-effort continuations.